**Two toggles, Check files and Check prompts and tool calls. Aren't they redundant?**

No, they see different content on claude.ai. A file check (beta, Claude Enterprise) sends covered file uploads to your AI security server. Text that the app sends along with the message never gets one: pasted text, voice text, and plain text or code files that the app reads itself all travel that way. A prompt check is the only thing that can see such text.

Leave **Check prompts and tool calls** on next to **Check files** for that reason. The pairing still has a limit, since a prompt check might see just part of a long text, or none of it.